To keep the wording of investigation and Claim / Evidence / Reasoning (CER) tasks the same for the Below, At and Above groups, a worksheet references each task and never re-types it:

```json
{"type": "from_shared", "key": "tN", "label": "N"}
```

A workspace block comes after the reference. Tier differences are placed around the shared text: only the Below worksheet may put a scaffold right above a task, one block at most, worded "For Task N — ...", and a tier-only addition like the Above group's "Go further" extension is given a separate heading. This one-task-at-a-time pattern is the science worksheet template in Anthropic's `k12-lesson-differentiation` skill.